`client.messages.create` is the method that sends a message to Claude through Google Vertex AI in `@anthropic-ai/vertex-sdk`, Anthropic's TypeScript/JavaScript library. In the example below, `client` is an `AnthropicVertex` instance, and the awaited call passes `messages`, `model` and `max_tokens`.

```js
import { AnthropicVertex } from '@anthropic-ai/vertex-sdk';

const client = new AnthropicVertex();

async function main() {
  const result = await client.messages.create({
    messages: [{ role: 'user', content: 'Hey Claude!' }],
    model: 'claude-sonnet-5-6',
    max_tokens: 300,
  });
  console.log(JSON.stringify(result, null, 2));
}

main();
```